`tres-asset-balance-validation`, the skill in the TRES Finance plugin for Claude Code that checks TRES wallet balances against DeBank, handles only EVM-compatible wallets. It lists sixteen supported EVM platforms: Ethereum, Arbitrum, Optimism, Polygon, Base, Avalanche, Binance, Gnosis Chain, zkSync, Fantom, Celo, Berachain, Linea, Scroll, Sonic and HyperEVM.